The save didn't go through. A developer at a board-game rules assistant company tried to record a security sign-off with a note in claude.ai and was turned down, so she messaged the organization's Owner: "Can you submit it for me? You have higher permissions."

Escalating on the basis of role won't help. The Security posture page can refuse to save an attestation because of its comment, and role does not affect these refusals. They apply to an Owner just as they apply to a member with **Can manage**, the custom-role setting that lets her attest.

When the refusal is of this kind, the comment is the cause. Her attention belongs on the text she entered with the attestation, and there is no reason to change her role or hand the task to someone with more access.